A valuation tool for startup founders makes two passes: one request applies the company's discounted cash flow (DCF) method, and separate code copies the numbers into a workbook. The developer wants one step.

Agent Skills, folders of instructions and scripts that extend Claude, can be mixed in a single Claude Messages API request regardless of who made them. Anthropic's pre-built Excel Skill (`xlsx`) uses `"type": "anthropic"`, while an uploaded DCF Skill uses `"type": "custom"` with the ID from its create response. Both require the code execution tool. In Python:

```python
client = anthropic.Anthropic()

dcf_skill_id = "skill_01AbCdEfGhIjKlMnOpQrStUv"

response = client.messages.create(
    model="claude-opus-5-6",
    max_tokens=4096,
    container={
        "skills": [
            {"type": "anthropic", "skill_id": "xlsx", "version": "latest"},
            {"type": "custom", "skill_id": dcf_skill_id, "version": "latest"},
        ]
    },
    messages=[
        {"role": "user", "content": "Build a DCF valuation model for a SaaS company"}
    ],
    tools=[{"type": "code_execution_20250825", "name": "code_execution"}],
)
```